**I hand-wrote a `.env` with the passwords and keys, and my self-hosted Claude Managed Agents Compose stack refuses to start. What might I have left out?**

Look for `CMA_PG_USER`. It's easy to skip because it isn't a password or key, but the Docker Compose stack doesn't start without it. The variable names the role of the stack's PostgreSQL database, and the quickstart sets it like this:

```text
CMA_PG_USER=cma_server
```

Add the line to the `.env` file that sits beside `docker-compose.yml`. The quickstart's file has five entries in total, so compare yours against the other four as well: `CMA_PG_PASSWORD`, `ANTHROPIC_API_KEY`, `CMA_SERVER__API_KEY` and `CMA_STORE__CREDENTIALS_ENCRYPTION_KEY`.